Progress updates, the notes that Claude writes between tool calls for display as a status line, are a beta feature on nine models. The Fable models are `claude-fable-5-2`, `claude-fable-5-1` and `claude-fable-5`. The Mythos models are `claude-mythos-5-2` and `claude-mythos-5-1`. Opus support covers `claude-opus-5-6` and `claude-opus-5-5`, and Sonnet support covers `claude-sonnet-5-6` and `claude-sonnet-5-5`. On the Messages API, `thinking.display` set to `"updates"` makes the notes visible.